**Noisy wallets and rollup suggestions in TRES Finance**

A wallet with too many transactions, high-frequency activity or noisy ledger entries is a case where Claude is told to bring up rollup rules unprompted. Explicit requests lead to the same place: a user might say "too many transactions", "daily rollup" or "suggest rollup rules", or ask to consolidate transactions, cut transaction noise, or roll up gas fees, staking rewards or micro-transactions into summary entries. All of these triggers belong to tres-rollup-rules, a skill of the TRES Finance plugin for Claude Code.